**As a controller, I read weak audit committee oversight as a serious red flag for a material weakness. Does Anthropic's audit-support skill agree?**

It does. The audit-support skill in Anthropic's finance plugin says that ineffective entity-level controls, meaning broad controls that operate at the organizational level, are strong indicators of a material weakness. It singles out two in particular: audit committee oversight and tone at the top. The skill defines a material weakness as a deficiency, or combination of deficiencies, creating a reasonable possibility that a material misstatement of the financial statements will not be prevented or detected on a timely basis. "Strong indicator" is the skill's phrasing, and it notes that significance and materiality are context-specific concepts ultimately assessed by auditors.